**Two private MCP servers to hook up to self-hosted Claude Managed Agents: one at 192.168.4.20 with DNS that we run, the other with DNS that a vendor runs. Same setup for both?**

They take different routes. A private Model Context Protocol (MCP) server can be allowed by hostname or by IP address.

The first server fits the hostname route. Its name resolves into one of `10.0.0.0/8`, `172.16.0.0/12`, or `192.168.0.0/16`, and you control its DNS records. List the name in both `mcp.allowed_hostnames` and `mcp.private_hostnames`.

The vendor-managed one calls for an IP address in `mcp.allowed_hostnames`. That is the choice whenever you don't control the DNS records or the server sits in another address range. List an address only if you trust your other allowed MCP servers, because they can redirect requests to it.